To use functionality beyond the core Model Context Protocol (MCP) under the 2026-07-28 specification, both sides have to support it explicitly. The server declares capabilities in the result of `server/discover`, while the client, the host application's connector, declares its capabilities with every request. This negotiation is how optional, always opt-in modules with modular, specialized or experimental functionality are enabled, and MCP calls those modules extensions.